Where should the file live, and what goes in the YAML? A garden center's developer has a plant-care advisor on Amazon EKS and wants Kubernetes itself to supply the credential that the app uses for the Claude API.

Workload Identity Federation (WIF) exchanges a projected service-account token for Claude API access, and the Anthropic SDK reads that token from disk. This route works only inside a pod. The Pod spec needs a projected volume, a read-only mount and a variable naming the file:

```yaml
spec:
  serviceAccountName: inference-worker
  volumes:
    - name: anthropic-token
      projected:
        sources:
          - serviceAccountToken:
              audience: https://api.anthropic.com
              expirationSeconds: 600
              path: token
  containers:
    - name: app
      image: your-registry/inference-worker:latest
      env:
        - name: ANTHROPIC_IDENTITY_TOKEN_FILE
          value: /var/run/secrets/anthropic.com/token
      volumeMounts:
        - name: anthropic-token
          mountPath: /var/run/secrets/anthropic.com
          readOnly: true
```

The file location joins `mountPath` with the projection's `path: token`, giving `/var/run/secrets/anthropic.com/token`. The federation rule, organization, service account and workspace ID variables go in the same `env` list.